**Tool-based search with `search_result` blocks**

Tool-based search is one of two ways to give Claude citable search results in the Claude API. Claude calls a custom tool, such as a knowledge base search, and the application answers with a `tool_result` whose content is `search_result` blocks, each with a source, a title and text. The method fits real-time searches and dynamic RAG (Retrieval-Augmented Generation) applications. The tool should return only the most relevant results, since sending everything that matched risks context overflow. The alternative method places pre-fetched results directly in a user message.